When a cookbook publisher cancelled a title, its developer removed every related conversation from Claude Enterprise by script. A week later, an editor found that the recipe documents Claude had built were still there.

That result is expected in the Compliance API. Deleting a chat also deletes its other artifacts, but its code artifacts, a category that includes Claude Docs documents, stay behind. The script has to delete those separately.

No extra delete scope is needed for it. On an Enterprise Admin API key, `delete:compliance_user_data` can delete chats, files, projects, project documents and code artifacts. It does not cover read endpoints, so a script that first lists the leftover items also needs `read:compliance_user_data`. Both scopes work only while the Compliance API is on.